**`query()` with the `sandbox` option: a build-and-test run in the TypeScript Agent SDK**

`query()` runs a sandboxed build and test in the TypeScript Agent SDK when its `sandbox` option enables the sandbox, auto-approves Bash commands and allows local binding. The loop prints the result. The try/catch is needed because a single-shot `query()` throws after yielding an error result, for instance when the sandbox can't start.

```typescript
import { query } from "@anthropic-ai/claude-agent-sdk";

try {
  for await (const message of query({
    prompt: "Build and test my project",
    options: {
      sandbox: {
        enabled: true,
        autoAllowBashIfSandboxed: true,
        network: { allowLocalBinding: true }
      }
    }
  })) {
    if ("result" in message) console.log(message.result);
  }
} catch (error) {
  console.log(`Session ended with an error: ${error}`);
}
```